The Zoom Meeting SDK for Web can be loaded from the CDN at `source.zoom.us`. Five vendor scripts (react, react-dom, redux, redux-thunk and lodash) are required for both views, followed by the file for either Client View or Component View. `{VERSION}` is replaced with the latest version of `@zoom/meetingsdk` on npm, for example `3.11.0`.

```html
<script src="https://source.zoom.us/{VERSION}/lib/vendor/react.min.js"></script>
<script src="https://source.zoom.us/{VERSION}/lib/vendor/react-dom.min.js"></script>
<script src="https://source.zoom.us/{VERSION}/lib/vendor/redux.min.js"></script>
<script src="https://source.zoom.us/{VERSION}/lib/vendor/redux-thunk.min.js"></script>
<script src="https://source.zoom.us/{VERSION}/lib/vendor/lodash.min.js"></script>

<!-- Client View -->
<script src="https://source.zoom.us/zoom-meeting-{VERSION}.min.js"></script>

<!-- OR Component View -->
<script src="https://source.zoom.us/zoom-meeting-embedded-{VERSION}.min.js"></script>
```